**The mention group `members` path in the Zoom Team Chat API**

`/chat/channels/{channelId}/mention_group/{mentionGroupId}/members` is where the Zoom Team Chat API manages who belongs to a channel mention group. It accepts three methods, according to the Team Chat reference of the Zoom plugin in anthropics/knowledge-work-plugins. GET lists the group's members, POST adds channel members to the group, and DELETE removes members from it. Their operation IDs are:

```
GET    listTheMembersOfMentionGroup
POST   addAChannelMembersToMentionGroup
DELETE removeChannelMentionGroupMembers
```